A platform administrator at a publishing house has an agent session with a memory store attached, and he holds the ID of that attachment. He has only seen repositories looked up so far and assumes that memory needs some other route.

The same Claude API endpoint covers it. In the Managed Agents beta, a memory store attached to an agent session is represented by a `BetaManagedAgentsMemoryStoreResource` object, and Get Session Resource can return that object. The other two possible results are `BetaManagedAgentsGitHubRepositoryResource` and `BetaManagedAgentsFileResource`.

He calls the endpoint with the session ID and the resource ID of the memory store attachment:

```bash
curl https://api.anthropic.com/v1/sessions/$SESSION_ID/resources/$RESOURCE_ID \
    -H 'anthropic-version: 2026-10-21' \
    -H 'anthropic-beta: managed-agents-2026-04-01' \
    -H "Authorization: Bearer $ANTHROPIC_API_KEY"
```